Gabriel maintains scripts for a platform that uses Claude through Google Cloud (Anthropic managed). He signs in with `gcloud`, and he wants to pull one version of an eligibility list to his machine using those credentials.

The Download Eligibility List endpoint is reachable there under a project-scoped URL on `claude.googleapis.com`, with an access token printed by `gcloud` as the bearer token:

```bash
curl https://claude.googleapis.com/v1/projects/$ANTHROPIC_GOOGLE_CLOUD_PROJECT/locations/global/claudeOrganization/invoke/v1/user_profiles/eligibility_lists/$ELIGIBILITY_LIST_ID/content \
    -H 'anthropic-version: 2026-10-21' \
    -H 'anthropic-beta: platform-efs-attestation-2026-11-05' \
    -H "Authorization: Bearer $(gcloud auth application-default print-access-token)"
```

Gabriel sets `ANTHROPIC_GOOGLE_CLOUD_PROJECT` to his project and `ELIGIBILITY_LIST_ID` to the ID of the version he wants (`elst_...`). The usual path, `/v1/user_profiles/eligibility_lists/{eligibility_list_id}/content`, follows `claudeOrganization/invoke`. Since the endpoint is in beta, the `anthropic-beta` value shown must be sent, and his platform must be one that Anthropic has approved for this.